**Am I right that the Common Room weekly prep brief still works if I haven't hooked up a calendar?**

Yes. When no calendar is connected, the `weekly-prep-brief` skill in the Common Room plugin tells Claude to get the meeting list from you directly. The skill gives Claude this wording to use: "To build your weekly prep brief, I'll need your upcoming external calls. Please list them: company name, date/time, and attendee names." So you supply three details per call: which company, when it happens, and who is attending. The rest of the process, from confirming the list to compiling the brief, then proceeds from the calls you listed.